A developer with a finished change can have Claude push it, open the pull request, review it, and address feedback and failing checks with a single command. The developer's own permissions and the repository's branch rules still determine what is allowed to merge. Rollout in Claude Code and the desktop app started on November 23, 2026. This individual entry point to Anthropic's Claude Ship is `/ship`.